**Questions from a developer's first week**

These come from a developer who was granted `roles/claude.user` on a project that uses Claude Models on Google Cloud (Anthropic managed).

**Where do I type my email address to sign in to our Anthropic organization?**
Nowhere. This offering has no email sign-in for the organization. People enter the Claude Console by going to the Claude page in the Google Cloud console and clicking **Open Claude Console**.

**My API calls work. Why can't I get into the Claude Console?**
Google Cloud IAM decides who can open it, and your role isn't enough. Three roles are predefined: `roles/claude.viewer`, `roles/claude.user` and `roles/claude.admin`. Only `roles/claude.admin`, held on the project, opens the Claude Console.

**Do I need that admin role to work with batches or files?**
No. Batches, files, skills and Claude Managed Agents resources are workspace resources, and `roles/claude.user` covers creating and changing them. `roles/claude.admin` covers the same work. A teammate with only `roles/claude.viewer` can't manage any of them, since that role is read-only.

**Suppose I'm made an admin. What will I see the first time?**
Google might show a consent screen asking you to allow the Claude Console. Choose the Google account that you use in the Google Cloud console. A checkbox may appear with the label **See, create, edit, and delete your Anthropic-managed Claude Platform resources**. If it does, select it and click **Continue**.

**What if I skip the checkbox?**
The Claude Console can't connect, and it prompts you to try again.